**`src/fixer.ts` and `src/github.ts` in Sentry autofix**

`src/fixer.ts` is the file in the Sentry autofix quickstart that runs one Claude Managed Agents session per Sentry issue. It also contains the event loop, the startup checks, and the handler for `open_pull_request`, the agent's one custom tool, which the host server answers with its own GitHub token. `src/github.ts` covers two GitHub tasks: the branch protection check and pull request creation.

```
src/fixer.ts    session per issue, event loop, open_pull_request handler, startup checks
src/github.ts   branch protection check, pull request creation
```